While writing error handling for an internal dashboard, Lucía wants typed branches for each kind of failure. She needs to know what the nested part of an error contains and how its types are named.

Each error in the Claude platform's beta Environments API carries a `details` object of its own type, and that object repeats the `error_code`. For an archived environment, the type is `BetaEnvironmentArchivedErrorDetails`, and the two fields look like this:

```json
{
  "error_code": "environment_archived",
  "details": { "error_code": "environment_archived" }
}
```

A metadata failure follows the same pattern, with `BetaInvalidMetadataErrorDetails` holding `error_code: "invalid_metadata"`. Because the code is repeated, a function in Lucía's dashboard that receives only the `details` object can still tell which error occurred.